**Hosts for a `gcp_id_token` entry**

A `gcp_id_token` entry in the secrets file of Claude Code's self-hosted Agent Proxy adds a Google Cloud ID token to requests to the hosts it lists. Keep Google's API hosts out of its `allowed_hosts`, because most of the proxy's blocks for dangerous cloud calls don't cover that entry. This example lists a host that isn't Google's:

```yaml
gcp-id:
  identity: gcp_id_token
  allowed_hosts: [example.com]
```